**What `linked_organization_spend_limit_reached` does and doesn't reveal**

`linked_organization_spend_limit_reached` is the error to look up when the Claude API answers a Linked billing request with a 402. Linked billing is a beta Claude Platform OAuth feature that charges an app's requests to a linked customer's Claude organization. The API can return the 402 when nothing on the billed organization's account is able to pay. Two causes look the same in the response, a lack of credit and a spend limit, so your back end can't learn from it which one applied.